**Q: Agent says it found nothing online. `web_search` is definitely `enabled: true`. Claude Managed Agents, `limited` networking. Ideas?**

Look at `allowed_hosts` on the environment. Under `limited` networking the web tools are restricted to the hosts in that list, and when it lists no hosts, `web_search` and `web_fetch` return no search result or page. Enabling a tool in the agent config is only half of the setup.

Add the sites the tools must reach to `allowed_hosts`. Doing so also opens those hosts to the sandbox, the container where the agent's tools execute. When you know the sites in advance, put them in the web tool's own `allowed_domains` setting too.